**Advisor on a Q&A agent (Claude Managed Agents, beta)**

An advisor is consulted by an agent mid-turn. Agents that answer one question at a time, such as document Q&A, tutoring or support agents, are advised against extra passes: checkers, voters, re-check loops and further model calls that redo or grade the same answer. The advisor is not counted as one of those passes. Whether to add one is a separate choice, decided apart from that advice.